A developer at a small startup names her AI agents by typing "invoice-bot" or "mail-bot" into a settings field. A colleague points out that any process could claim the same name. She wants the minimum proper way to tell agents apart.

Anthropic's guide "Zero Trust for AI Agents" sets that minimum in its Foundation tier, the level meant for smaller deployments or initial implementations. For agent identity verification, Foundation calls for "unique cryptographic identifiers for each agent instance." The implementation has three parts:

- Assign persistent agent IDs backed by cryptographic material, not just labels.
- Track each agent's lifecycle from creation through retirement.
- Make the IDs appear in all logs and access requests.

The guide's reasoning is that identifiers alone are a labeling exercise, and that rooting them in cryptography makes identity forgery actually hard.